"Didn't I already say yes to that?" The owner of a dance studio asks this each time the booking app's connection drops and a room-swap request pops up again.

The app assumes that an approved request changes its label. In Claude Managed Agents (beta) it doesn't. A tool call carries an `evaluated_permission` value, and `ask` means the call needs a `user.tool_confirmation` event from you. After you approve it, the call still shows `ask`, so that field can't distinguish a fresh request from a settled one.

The session's own events hold the answer. After reconnecting, fetch the history, which in the Python SDK is `client.beta.sessions.events.list(session.id)`, and look for a `user.tool_confirmation` that you already sent for that call. Prompt the owner and send a confirmation only if none is there.